To stop MCP Inspector v2 from leaving unencrypted credentials on a machine with no reachable OS keychain, decide what you can accept. If retyping secrets every session is fine, choose the memory store:

```
MCP_INSPECTOR_SECRET_STORE=memory
```

If the file should remain, point `MCP_INSPECTOR_SECRET_KEY_FILE` at a generated key to encrypt it. Otherwise bring a keychain back, either by running in a desktop session or by installing libsecret and running a Secret Service like `gnome-keyring`. Each option ends the Inspector's automatic plaintext fallback to `~/.mcp-inspector/secrets.json`.